**Q: Which Zoom scope lets my app create and edit Contact Center dispositions?**

The scope is `contact_center_disposition:write:admin`, described as "Manage your contact center disposition information". That wording comes from the classic OAuth scopes reference in the Zoom plugin for Claude, the file `skills/oauth/references/classic-scopes.md` under `partner-built/zoom-plugin` in the `anthropics/knowledge-work-plugins` repository. The file cites https://developers.zoom.us/docs/integrations/oauth-scopes/ as its origin.

Six APIs are associated with the scope. Three act on a single disposition: Create a disposition, Update a disposition and Delete a disposition. The other three act on a disposition set: Create a disposition set, Update a disposition set and Delete a disposition set.